`defer_loading` marks a tool in a Claude API request so that, with tool search, its definition loads only when needed. Because the tool is declared up front, nothing in `tools` has to be edited later, which makes this the form of deferring tool context that stays valid for a conversation in flight. Editing `tools` mid-conversation restarts the prompt cache and, on Claude models that run the preserved-thinking check (which detects edits to the conversation as sent), invalidates thinking blocks in the history.